**Q: Total beginner here. What are the steps to get the Chat SDK × Claude Managed Agents research analyst running on my laptop?**

A: You need Node 22.9 or later and `@anthropic-ai/sdk` 1.0 or later, both of which `package.json` already specifies. In `managed-agents/chat-sdk` of the `anthropics/claude-quickstarts` repository, the commands run in this order:

```bash
cp .env.example .env
npm install
npm run setup
npm run dev
```

After the first command, add Anthropic auth, either by filling in `ANTHROPIC_API_KEY` in `.env` or by running `ant auth login` once. `npm run setup` prints a `CLAUDE_AGENT_ID` and a `CLAUDE_ENVIRONMENT_ID`; copy both into `.env` before starting the dev server. Then open `http://localhost:3000`, choose **New chat**, and ask for a brief on any topic.